**Q: Our tool has a person signing off on every AI output, and they almost never need to change anything. That should count as solid human review in a claude-for-legal impact assessment, right?**

A: No. The `aia-generation` skill, which runs AI impact assessments in the AI Governance plugin of Anthropic's claude-for-legal repository, reads that pattern the other way. Where human review exists, it has Claude ask how often the human actually changes the AI's output, and it states its view plainly: if the answer is "rarely", then "the human isn't really reviewing; they're rubber-stamping." The skill's default assessment template reflects this. Its "Human in the loop" field offers three values: Always, Nominally (rubber-stamp risk), and No.